**Why a prompt audit comes before any kept measurement**

An eval-driven cost-reduction search looks for the cheapest way to run a Claude-powered app at equal or better quality, usually during a migration from an older model and prompt to a current one. An eval is the scored test set that measures that quality. Before recording any number that will be kept, audit the existing prompt and request config. Dated prompt content and legacy request parameters corrupt every later comparison. The audit has two parts: a review of the prompt, and a check of the request parameters against the current Claude API surface. It is cheap, it runs once, and it removes noise from all later steps.

One measured migration shows the size of the effect. In its harder arm, which used a heavily dated, extended prompt, upgrading the model alone barely moved accuracy. Auditing that same prompt recovered more than ten times the gap. The milder arm, with only lightly planted cruft, measured a gap of about 2×. The multiple therefore scales with how dated the prompt is.

The mechanism is literalness. A current Claude model follows legacy scaffolding more literally than the older model it replaces. If the swap is judged under a dated prompt, the models can be ranked wrongly, and the swap can even add cost.

Request parameters carry their own hazard. In the same kind of measurement, a planted legacy thinking configuration in a dated budget-tokens shape was rejected outright, at the field level, on every current Claude model. Probes confirmed the rejection, and no comparison could run until the configuration was re-authored.